A tinkerer wants the tightest read rules she can get on her Linux laptop and blocks the root directory. She asks what that really hides, and whether `/bin` and `/lib` slip through, because on her usr-merged system they are symbolic links and not real directories.

```json
{
  "filesystem": {
    "denyRead": ["/"]
  }
}
```

On Linux, Anthropic Sandbox Runtime (srt) applies this entry by denying each directory in `/`, with three left aside: `/proc`, `/dev` and `/sys`. A symlink in `/`, such as `/bin` or `/lib` on a usr-merged system, gets no mount of its own. Its contents are covered anyway, because what the link leads to is denied together with the directory that holds it. To bring back a path that her command needs, she can use `allowRead`, which re-allows reading within denied regions.